Claude Code's prebuilt binaries are published for eight platforms: `darwin-arm64`, `darwin-x64`, `linux-x64`, `linux-arm64`, `linux-x64-musl`, `linux-arm64-musl`, `win32-x64` and `win32-arm64`. No binary ships for any platform outside that list. An unsupported platform is therefore one of the causes to check when the native binary is missing after installing the `@anthropic-ai/claude-code` package with npm.